**When `browserState` runs and when its report is shown**

`browserState` (Python: `_browser_state`) is the driver method that supplies a state report to the browser toolset, in beta in Anthropic's TypeScript and Python SDKs. The SDK invokes it after each call that returns a result, whether the call succeeded, failed or was refused. The `browser_state` block built from the report closes a successful result only. An error result goes out with no block.